Hikers plan routes in a trail-map company's desktop program and follow them in its phone app. Both should accept a Claude login, and the developer has to choose where the browser sends the user after approval.

In Sign in with Claude (beta), that address is the redirect URI. When the sign-in completes on the device, the kind of app determines it. The desktop planner can use a local redirect URI, and so can a CLI app. The phone app can use its own HTTPS redirect URI that opens the app.

The mobile route has a failure case to handle. The HTTPS URI might open in a browser instead of the app, so the one-time code reaches the company's server. The server at that URI must discard the code and redirect to an error page.